"Require your organization" is the minimum subject check for Claude Tag identity tokens, meant for cases where maintaining a list of exact agent subjects isn't practical. It takes one of two shapes. Either `sub` must begin with the organization's **Subject prefix**, `wimse://identity.anthropic.com/org/<your organization ID>/agent/`, with the `/agent/` part included, or the verifier pins `iss` together with `tenant`, which holds the same organization ID. Such a rule admits all agents in the organization, those in Slack channels created later among them.